**I assumed the allowlist tools in the Didit plugin for Claude would mirror the blocklist ones, with add, get and remove for each. Is that how they're listed?**

Not in the Claude marketplace listing. For blocklists, the Didit MCP server's listed tools are `didit_blocklist_add`, `didit_blocklist_get` and `didit_blocklist_remove`. For allowlists, the listing shows one tool, `didit_allowlist_add`. Two further tools use the `didit_lists_` prefix: `didit_lists_create` and `didit_lists_delete`. The Didit MCP server is the component that gives Claude access to Didit's identity and fraud stack, and blocklists are among the areas where the listing says users can run investigations.